**Claude's last reply: save it, don't send it**

After Claude responds with a `tool_use` and the tool has run, stateless habit says to send Claude's reply followed by the results. When the Claude Messages API already holds that reply on the server, leading with it produces an error. The reply goes into the application's own copy, and the request normally opens with the `user` message containing the `tool_result` blocks, or with the user's next turn in a chat. This is how continue requests work on message threads (beta), where no message already in the thread may be sent again.